"What do I actually do when I want to reword the prompt?" asks a new hire at a company that makes appointment software for veterinary clinics. The team's Claude agent is described in the repository, and she worries about producing a second copy of it.

Her team uses `ant apply` from the `ant` CLI (version 1.30.0 or later), which follows four steps:

1. Describe each Claude API resource in a file.
2. Run `ant apply`.
3. Approve the plan it shows.
4. Commit the `claude-lock.json` it writes.

That committed lockfile records which resource each file created, so the next run updates the same resources instead of creating new ones. To reword the prompt, she edits the agent's file and repeats the command:

```bash
ant apply agents/scheduler.md
```

This time the plan lists an update for the file instead of a create.